A nonprofit director is deciding which AI model to rely on for reading piles of technical material and drafting reports that officials and residents will see. One user's experience appears in Anthropic's case study on the Tahoe Lead Removal Project, the community group that pushed for removal of lead cables from Lake Tahoe. The team chose Claude for its ability to process large volumes of technical content and to provide reliable analysis for stakeholder communications. Organizer Evan Dreyer reported his own comparison: "When I tried other models, the quality was much lower, especially when it came to report creation. It wasn't even close." The judgment is Dreyer's, based on his trials, and report writing was the area where he saw the largest gap.